**Why would a Claude Tag channel have the guest policy `restrict` stored on it when nobody on my team chose that?**

One cause involves Slack Connect channels, which are channels shared with another organization. In Claude Tag read-only mode, adding Claude to a Slack channel normally doesn't set the channel up if Claude is off there. A Slack Connect channel is the exception. When Claude can't confirm that a full member of your organization added it, the channel can be set up even where Claude is off, and it then stores `restrict` as its guest policy.

Look at whether the channel is shared externally and who added Claude. The Claude Tag API, which manages this `guest_policy` setting, is in beta for Claude Enterprise organizations only.